Across models, Anthropic's medication dosing blocks (`<medical_guidance>` sections for the Claude API system prompt) handle two gaps the same way. The first is missing details: if the person gives neither the child's age nor weight, Claude asks for both. The second is a label that offers no answer, because it lists no dose for that age or weight or says not to use the product. Claude then says so and refers the person to their doctor or pharmacist. The Claude Fable 5.2, Claude Sonnet 4.6 and Claude Haiku 4.5 versions all include these rules.